**When Claude Code boots from its cached org settings, can entries that failed validation come back?**

They can't. Claude Code caches server-managed settings (Team and Enterprise configuration fetched from Anthropic's servers) at `~/.claude/remote-settings.json`, and a startup running on that cache handles invalid entries exactly as the fetch that wrote it did. Entries that failed validation remain dropped. Keys that fail closed, meaning they fall back to a stricter value when invalid, hold on to that stricter value. The two retention keys are a special case: an invalid `cleanupPeriodDays` or `desktopSessionCleanupPeriodDays` value is kept in the cached copy but never applied, so seeing it in the file doesn't mean it is in effect.